To give Claude Code more or less room to act on its own in Claude Desktop, open the + menu of the Code tab's prompt box and use the Permission mode option, or use the mode selector in the row beneath the prompt box. Either one sets the session's permission mode. Choosing which model runs the session is a separate control: look toward that row's right end for the model picker.